**Default read access in the Claude Code Bash sandbox**

Claude Code's Bash sandbox, which uses the operating system to limit the shell commands Claude runs, leaves reading broad by default. A sandboxed command can read most of the files that you can read on the computer running Claude Code. That includes credential files such as `~/.npmrc` and `~/.kube/config`. Some common credential locations are hidden from sandboxed commands on macOS, Linux, and WSL2 with Claude Code v2.1.341 or later, though some Claude Desktop sessions leave them readable.